**Q: What does Anthropic consider the biggest payoff of coding agents for an engineering organization as a whole?**

In its article on the key benefits of agentic coding, Anthropic calls one benefit the most strategic: breaking the linear relationship between system complexity and team size. Traditionally, it says, more complex software demands proportional growth in engineering headcount, which raises communication overhead and makes coordination harder. The article claims that a team of ten engineers supported by agentic systems, meaning autonomous AI agents like Claude Code, can tackle workloads that traditionally require twenty or thirty. Anthropic frames this as multiplying developers' effectiveness rather than replacing them.